**Auditing what an agent's scripts can reach before trusting approvals**

An approval step is only as strong as the credentials kept away from the scripts it governs. With async tools in Claude Managed Agents, a script holding the wrong credential can send the confirmation for its own call. The audit has two parts. First, check that the agent has been given no Developer API key and no Claude API access token. Second, on a self-hosted worker, check that tool calls are cut off from the cloud metadata server and from the worker's AWS or Google Cloud credentials.